Analytics Chat is a Claude feature that Anthropic announced as generally available on the Enterprise plan. The announcement appeared in the Claude changelog under the title "Analytics Chat is now generally available." The entry lists Claude as the product, IT and admins as the department, and Enterprise as the account type. It describes a way to ask Claude about an organization's usage in plain language.